**AD FS here. I put our relying-party trust's GUID in `resource` and it doesn't match. Why?**

Claude Desktop on 3P (third-party deployments) sends a `resource` value that has no scheme as `https://<value>`. A bare GUID or plain name is therefore rewritten and does not match. For AD FS (Active Directory Federation Services), `resource` in `inferenceGatewayOidc` has to be one of the relying-party trust's identifiers, so add an `https://…` or `urn:…` identifier to the trust and enter that one.

```json
"bearerTokenType": "access_token",
"resource": "https://gateway.example.com"
```

Use `resource` only with `bearerTokenType` set to `access_token` and an identity provider that supports RFC 8707. Users have to sign in again after you change it. The key is deprecated in favor of `inferenceIdpOidc` but still works.